`event_deltas[]` belongs to a single stream request in Claude Managed Agents, not to the session. Adding it turns on live previews (events sent while the model is still generating) for that connection alone, and it is repeated once for each event type to preview. The Python SDK, under its `client.beta` namespace, exposes it as the list argument `event_deltas`:

```python
stream = client.beta.sessions.events.stream(
    session_id=session.id,
    event_deltas=["agent.message"],
)
```

A second connection to the same session that omits the parameter receives buffered events only, with no `event_start` or `event_delta` preview events.